**Q: Delinea Secret Server plugin for Claude: using a secret means exposing the password, right?**

Not according to the plugin's listing in the Claude marketplace. The listing describes the Delinea Secret Server plugin as a way to "find and use secrets without exposing passwords." That phrase covers two actions, locating a secret and putting it to use, and the listing's claim is that both happen without passwords being exposed. Secret handling is the first capability named for the plugin, which lets users work with Delinea Secret Server and the Delinea Platform from Claude.